**Questions and answers: what Claude Code does and doesn't do for user profiles on Amazon Bedrock**

*Why can't I follow one setup procedure for every cloud platform?*
User profiles let Claude requests be attributed to your end customers, and three parts of their setup vary with the cloud platform. The platform decides which organization holds the profiles, what has to be linked to that organization beforehand, and which part of a request carries the profile's ID.

*Can Claude Code handle this?*
It handles the code. The `/claude-api user-profiles` subcommand adds user profiles to your code and places each ID where the platform expects it. Linking is outside its scope: it does not link accounts, projects, or organizations.

*What is left for me on Amazon Bedrock?*
You need an organization in which to create the profiles. That is an organization on the Claude API, unless you choose to create them on Claude Platform on AWS. Then, before sending IDs, you link AWS accounts to that organization.

*Which AWS accounts?*
Every account that sends user profile IDs to Amazon Bedrock. If three accounts send IDs, all three need a link to the organization that creates the profiles.

*Where do I start a link?*
That depends on the account. When you want Enterprise Frontier Safeguards or zero data retention (ZDR) for it, always begin the link from AWS, and ask your Anthropic account team for the procedure. Any other account is linked from the Verification Portal.

*Is there a step after linking in the Verification Portal?*
Yes. Tell your Anthropic account team which accounts you linked.